`sources.reply_mode` is a read-only member of the `sources` block in the `anthropic_beta_claude_tag_slack_workspace` data source of the Anthropic Terraform provider. It gives the settings level that `reply_mode`, the setting for how Claude takes part in a channel, comes from. That level is the channel when the channel stores a reply mode. With `include_inherited=true` and no stored mode, it is `default`.

```hcl
data "anthropic_beta_claude_tag_slack_workspace" "example" {
  find_one_by = {
    slack_workspace_id = "T0123ABCD"
  }
  include_inherited = true
}
```